A physical, valid photo ID issued by a government and a camera-equipped phone are what a person should gather when Claude asks them to confirm who they are. The phone is there for a live selfie, which may be requested, and the ID must be the actual document that the person is holding. These two items cover Anthropic's identity verification for someone verifying as an individual.